`releaseChannel` (the update channel), `relaunchEnforcementHours` (the hours allowed before a required restart) and `configRecheckIntervalMinutes` (the minutes between configuration checks) share a rule in Claude Desktop's managed configuration. When a mobile device management (MDM) profile contains only app-behavior keys, the app ignores user or server values that could undo these keys. An administrator who relies on any such value has to set it in MDM.